**Every experiment we run seems to add another agent version in Claude Managed Agents. Can we stop cluttering the history?**

Yes, as long as the change only has to last for one session. Claude Managed Agents (beta, header `managed-agents-2026-04-01`) accepts an overrides object as the `agent` value when you create a session. Set its `type` to `"agent_with_overrides"`, give the agent's `id`, and add the settings that should differ. That session runs with the altered configuration, and no agent version gets created. The usual cases are testing another model and granting one session an extra tool. A supplied value replaces the agent's value completely, so a `tools` override has to name every tool the session needs.

```python
session = client.beta.sessions.create(
    agent={
        "type": "agent_with_overrides",
        "id": agent.id,
        "model": {"id": "claude-sonnet-5-6"},
    },
    environment_id=environment.id,
)
```

This is the Python SDK; on Amazon Bedrock, most session samples need changes.